A help-desk technician gets a ticket from a data scientist: her coding assistant's preferences and add-ons look different from last week, and she doesn't remember touching them.

Changes to a user's Claude Code data on Anthropic servers are recorded in the Compliance API's activity feed, which `GET /v1/compliance/activities` returns. Four types divide the ground:

- `claude_code_user_settings_updated`: synced settings were updated or deleted.
- `claude_code_user_memory_updated`: synced private memory was updated or deleted.
- `claude_code_user_plugins_updated`: the selection of which plugins are installed and enabled was updated.
- `claude_code_user_marketplaces_updated`: plugin marketplace selections were updated.

For this ticket, the technician filters on settings and plugins:

```http
GET /v1/compliance/activities?activity_types[]=claude_code_user_settings_updated&activity_types[]=claude_code_user_plugins_updated
```

Memory shared with the organization is a separate matter and is logged as `claude_code_team_memory_updated`.